**Which Anthropic headers does Get Tunnel Certificate take?**

I'm writing a typed wrapper around our existing Admin API call that fetches an MCP tunnel certificate, and I want the header types to be right.

**Answer:** Two headers are defined for the Claude Admin API's Get Tunnel Certificate endpoint. `anthropic-version` is a string and is optional. `anthropic-beta` is an array of `AnthropicBeta` values. A request might send them like this:

```
anthropic-version: 2026-10-21
anthropic-beta: mcp-tunnels-2026-05-19
```

Because the endpoint is deprecated, your wrapper has a limited life. Existing integrations work with `mcp-tunnels-2026-05-19` and the `org:manage_tunnels` scope until the migration window closes and the endpoint is removed; `/v1/tunnels` on the Claude API supersedes it.